`output_config` carries the `effort` field, which governs how much Claude Opus 5.6 thinks in a Messages API request. Its five levels are `low`, `medium`, `high`, `xhigh` and `max`, and `medium` is the default. The `thinking` parameter (`Thinking` in C# and Go) doesn't switch anything off on this model: adaptive thinking is on whether it's omitted or given the type `"adaptive"`. This Python call asks for more thinking than the default:

```python
client.messages.create(
    model="claude-opus-5-6",
    max_tokens=16000,
    thinking={"type": "adaptive"},
    output_config={"effort": "high"},
    messages=[{"role": "user", "content": "..."}],
)
```